**The Bash tool and comment-first commands**

The Bash tool in Claude Code, starting with version 2.1.113, shows the full command in the transcript when a multi-line command begins with a comment line. Anthropic's changelog describes the change as closing a UI-spoofing vector. It concerns specifically those commands that span several lines and whose first line is a comment.